**How `ext-tasks` and `ext-skills` got their repositories**

The Model Context Protocol (MCP) Core Maintainers created `ext-tasks` and `ext-skills` by renaming experimental repositories. SEP-3392, the Extension Lifecycle proposal created 2026-09-25, keeps renaming as an option when a prototype needs a new `ext-<area>` home, and joining an area repository that already exists is also possible. In each case, entering Beta means that the specification ends up under `specification/beta/` in that repository. This path applies to extensions that began in an `experimental-ext-<name>` repository.